**Q: How do I get new material into an investigation I've already opened with the claude-for-legal employment plugin?**

Use the "Add data" mode (Mode 2) of the internal-investigation skill in the employment-legal plugin, part of Anthropic's claude-for-legal GitHub repository. Three things trigger it: running `/employment-legal:investigation-add`, saying "add to the [matter] investigation", or pasting documents or interview notes. If several investigation folders exist, the skill has Claude ask which matter the data belongs to; with only one, it proceeds. When the type of data isn't clear from context, Claude is told to ask whether it is interview notes (and whose interview), a document batch such as emails, records or files, attorney notes or observations, or an Upjohn warning confirmation.